**Authenticating with an identity token from the environment (Rust)**

Three pieces of information let the Anthropic Rust SDK authenticate from an identity token: a federation rule ID in `ANTHROPIC_FEDERATION_RULE_ID`, an organization ID in `ANTHROPIC_ORGANIZATION_ID`, and the token, supplied through either `ANTHROPIC_IDENTITY_TOKEN` or `ANTHROPIC_IDENTITY_TOKEN_FILE`. All three must be present. Together they form a workload identity, represented by `credentials::WorkloadIdentity`. The builder's `build` method considers it second, after a profile named by `ANTHROPIC_PROFILE`, and only when `ANTHROPIC_API_KEY` and `ANTHROPIC_AUTH_TOKEN` are both unset.